A loop in the draft onboarding script for an insurance-claims summarizer walks through every seat at a brokerage, 60 in total, and registers each adjuster with Anthropic. A second loop registers the vendor's own QA team.

Both loops can go. On Claude Platform, a user profile represents one end customer so that Anthropic can separate that customer's Claude API traffic from other traffic. The brokerage is the end customer, and a company gets a single user profile rather than one for each person in it. The script should call `POST /v1/user_profiles` once for the brokerage and store the returned `uprof_` ID. That same ID goes on every request made for any of the 60 adjusters. Letting Anthropic tell apart people within one company is a separate, additional step.

The QA team's requests are the vendor's own usage, and own usage doesn't need a user profile.